# Worked example: one support ticket through a router

This walkthrough follows the third test ticket in the Claude Cookbook's "Basic workflows" notebook, a Python example published December 19, 2024. The ticket exercises routing, a pattern in which an LLM picks a specialist prompt for an input and that prompt then produces the answer.

**The input.** Mike writes under the subject "How to export data?": "I need to export all my project data to Excel. I've looked through the docs but can't figure out how to do a bulk export. Is this possible? If so, could you walk me through the steps?"

**The choice.** Four teams were on offer: billing, technical, account and product. The selector LLM picked technical. Its explanation called the ticket a how-to question about product functionality that required technical knowledge of the export process. As evidence it pointed to the keywords "export," "data" and "bulk export," plus Mike's reference to documentation, and it ruled out a billing, account or general product inquiry.

**The specialist prompt.** The technical route gives these guidelines:

```text
You are a technical support engineer. Follow these guidelines:
1. Always start with "Technical Support Response:"
2. List exact steps to resolve the issue
3. Include system requirements if relevant
4. Provide workarounds for common problems
5. End with escalation path if needed
```

**The reply.** Each guideline had a counterpart in the recorded output. It began with "Technical Support Response:" and listed ten numbered export steps. A "System Requirements" block followed, then "Common Issues & Workarounds" covering export timeouts and failed downloads, and finally an "Escalation Path." The layout came from the route's prompt, so the selector's choice of team also settled what shape Mike's answer would take.